Permission policies and tool disabling are separate controls in Claude Managed Agents (beta). A permission policy (`auto`, `always_ask`, or `always_allow`) works on a tool that is enabled and controls when that tool runs. Disabling goes further and removes the tool from the agent entirely. Use a policy for a tool that the agent should keep under conditions you choose, and disable a tool that the agent should not have.